Linked billing, a beta feature of the Claude Console, replaces key sharing with an approved connection. Some third-party apps run Claude on a customer's behalf, and customers may have given such an app their API key. Under linked billing, the organization approves a connection to the app instead, and Anthropic bills the organization directly for Claude usage there. The app never receives the organization's API key, and it never receives the user's Claude password.